**Surely the Anthropic Ruby client needs some tracing flag before it works with OpenTelemetry? What's the least I can get away with?**

No flag is needed in the minimal setup. It has three parts: two `require` lines, a configure block that adds a span processor, and a plain client constructor.

```ruby
require "anthropic"
require "opentelemetry/sdk"

OpenTelemetry::SDK.configure do |config|
  config.add_span_processor(
    OpenTelemetry::SDK::Trace::Export::SimpleSpanProcessor.new(
      OpenTelemetry::SDK::Trace::Export::ConsoleSpanExporter.new
    )
  )
end

client = Anthropic::Client.new
```

`Anthropic::Client.new` is called with no tracing arguments at all. The work happens in `OpenTelemetry::SDK.configure`, where `config.add_span_processor(...)` receives the processor, which in this example prints each span to the console. Run that block before the first Claude API call that you want traced. The client's `open_telemetry:` option exists for further settings.